**Dated charts and a short video**

Marcus runs customer support. Every time he shows a chart in a meeting, somebody asks how old the numbers are. He also wants a brief animated walkthrough of a new help feature to show new hires.

Claude Data answers the first need. It is a dashboard of the user's data in which each chart shows when its data was last refreshed, and it is available on paid plans. Claude Motion answers the second: it makes an animated explainer, chart or product walkthrough that can be downloaded as an MP4 file. Claude Motion is in beta on Team and Enterprise plans.

Both are artifacts, work products made in a conversation and opened beside the chat. Marcus asks Claude for each one and can request changes to either; he can also edit the dashboard directly. On Enterprise, an organization Owner chooses which artifact kinds are on.